**Q: If Claude does the talking, what did Yoodli's own engineers actually build?**

On top of Claude's conversational foundation, the engineering team at Yoodli, an AI sales roleplay platform, built persona design, evaluation rubrics, conversation memory and integrations with customer-specific sales methodologies. Anthropic's case study on Yoodli names Sandler and MEDDIC as examples of those methodologies. Both are structured frameworks that define how reps qualify and advance deals. CTO Derek Sessions described the division of work like this: "Claude provides the core conversational intelligence, and our engineering work shapes it into a structured, realistic practice experience."